API version 2026-10-21 is a version of Anthropic's API, announced as out in the changelog on claude.com under the title "API version 2026-10-21 and new major SDK versions". The announcement covered the API version together with new major versions of Anthropic's client SDKs (software development kits) and of the ant CLI, a command-line interface. Anthropic stated that a migration guide walks users through the upgrade.